**The second Extensions Track SEP: entry to Stable**

Under SEP-3392 (Extension Lifecycle, created 2026-09-25), the second Extensions Track SEP is the proposal that moves a Model Context Protocol extension into the Stable stage; the first was the one for Beta. An Extension Maintainer, meaning a maintainer listed in the extension repository's `MAINTAINERS.md`, or the Working Group submits it. Review and acceptance follow the same process as a Standards Track SEP. Once it reaches Final, the extension moves to `specification/stable/<name>` and the Extension Maintainers publish its first Stable revision.